**True or false: four claims about the advisor tool on Google Cloud**

Test yourself on the advisor tool, which pairs a faster executor model with a higher-intelligence advisor model, as offered through the Messages API on Claude Models on Google Cloud (Anthropic managed).

**1. "Only 5-series models are supported."** False. The beta list also has five 4-series entries: Claude Opus 4.8, Claude Opus 4.7, Claude Opus 4.6, Claude Sonnet 4.6 and Claude Haiku 4.5. The other entries are Claude Opus 5.6, Claude Opus 5.5, Claude Opus 5, Claude Sonnet 5.6, Claude Sonnet 5.5, Claude Sonnet 5, Claude Haiku 5.5, Claude Fable 5.2, Claude Fable 5.1, Claude Fable 5, Claude Mythos 5.2, Claude Mythos 5.1 and Claude Mythos 5.

**2. "The tool is already part of the standard API."** False. It is in beta and is reached with the header `advisor-tool-2026-03-01`. Beta headers exist so that developers can try experimental features and new model capabilities ahead of their arrival in the standard API.

**3. "The advice is kept on the server after the call so it can be fetched later."** False. The advisor model's output is delivered in the API response, as an `advisor_tool_result` block, and the tool's zero data retention (ZDR) handling leaves nothing stored server-side afterward.

**4. "ZDR eligibility can still depend on the model."** True. Restrictions apply to Covered Models such as Claude Opus 5.6, which require 30-day data retention unless the organization qualifies to use them with ZDR. That condition also holds when the Covered Model is the advisor.